**Old fingerprint: what it refers to with a supplied server certificate**

The old fingerprint, in a CA replacement for a Claude Enterprise MCP tunnel where you supplied the server certificate, is the SHA-256 fingerprint of a certificate authority (CA) certificate. Take it from the `ca.crt` of the CA that signed the deployed `tls.crt`, and record it as the first step. It's needed again at the end, when an Owner looks under **Certificates** on the tunnel's page for the CA with that fingerprint and revokes it after the tool-call test passes.